**Q: How does Claude know when one of my skills applies without loading everything in it?**

It relies on the metadata in the skill's YAML frontmatter, the header that includes the `description` field. Anthropic's "The Complete Guide to Building Skills for Claude" quotes Anthropic's engineering blog on this point: "This metadata...provides just enough information for Claude to know when each skill should be used without loading all of it into context." The guide calls this the first level of progressive disclosure, meaning that Claude starts from that brief information about a skill instead of the skill's full contents.